**What a client adds when it moves to the new MCP version**

Only one or two extra HTTP headers per message: that is the standard-header change SEP-2243 (created 2026-02-04) asks of existing Model Context Protocol (MCP) clients and SDKs on the Streamable HTTP transport. Clients already attach headers such as `Mcp-Protocol-Version`, so the addition is small. It is still mandatory once a client uses the protocol version in which these headers are introduced. A POST carrying any request or notification needs `Mcp-Method`, and one carrying `tools/call`, `resources/read` or `prompts/get` also needs `Mcp-Name`.